**Frontmatter of the complete command template (plugin-dev)**

The complete command template in the documentation-patterns reference of the plugin-dev plugin's command-development skill begins with YAML frontmatter, the block between `---` lines at the top of a Claude Code slash command file. It sets four fields: `description`, `argument-hint`, `allowed-tools` and `model`. The `description` is meant to be clear, actionable and under 60 characters.

```markdown
---
description: Clear, actionable description under 60 chars
argument-hint: [arg1] [arg2] [optional-arg]
allowed-tools: Read, Bash(git:*)
model: sonnet
---
```